**Q: Esc used to clear my prompt in agent view with one press. Now it needs two, and sometimes it drops me into a conversation instead of my shell. Bug?**

Neither is a bug. In Claude Code's agent view (research preview), `Esc` closes the peek panel, clears the input, or exits, and on v2.1.323 or later clearing a prompt takes two presses. If you opened agent view by pressing `←` to background your session, the final `Esc` returns to that conversation rather than exiting. With vim editor mode on, `Esc` in the input switches from INSERT to NORMAL mode and keeps your text.

`Ctrl+C` clears the input and exits when pressed twice, though with text selected on screen the press clears the selection instead. On v2.1.311 or later, `Ctrl+D` twice on an empty dispatch input also exits.